**Tracing where a Claude Tag workspace setting came from**

A Slack workspace's Claude settings can be set at more than one settings level, so a value alone does not tell you its origin. In the public beta Anthropic Terraform provider, the `anthropic_beta_claude_tag_slack_workspaces` data source reports the origin of six settings: whether Claude is on (`enabled`), its environment (`environment_id`), its `guest_policy`, its `instructions`, its `model` and its `reply_mode`. These six origin records are grouped on each item under the read-only attribute named `sources`.

```
items.sources.enabled
items.sources.environment_id
items.sources.guest_policy
items.sources.instructions
items.sources.model
items.sources.reply_mode
```